Between January and April 2026, four models stopped being available on the Claude API. The first, on Jan 5, was `claude-3-opus-20240229` (Claude Opus 3). Feb 19 took two more, `claude-3-7-sonnet-20250219` (Claude Sonnet 3.7) and `claude-3-5-haiku-20241022` (Claude Haiku 3.5). The last, on Apr 20, was `claude-3-haiku-20240307` (Claude Haiku 3). Microsoft Foundry, Claude Platform on AWS and Anthropic-managed Claude Models on Google Cloud use the same calendar, unlike Amazon Bedrock and Google-managed Claude Models on Google Cloud, which have their own.